Dispatchers at a courier firm use a terminal assistant built on Claude Opus 5.6. They can read Claude's commentary live, but the route it hands to the planning tool never shows, because the code prints only one kind of update.

In a streaming beta tool runner from the TypeScript SDK (created with `stream: true`), both kinds of output arrive as `content_block_delta` events, and `event.delta.type` tells them apart. A `text_delta` carries answer text in `event.delta.text`. An `input_json_delta` carries a fragment of the tool's arguments in `event.delta.partial_json`.

```typescript
for await (const messageStream of runner) {
  for await (const event of messageStream) {
    if (event.type !== "content_block_delta") continue;
    switch (event.delta.type) {
      case "text_delta":
        process.stdout.write(event.delta.text);
        break;
      case "input_json_delta":
        process.stdout.write(event.delta.partial_json);
        break;
    }
  }
}
```

Those argument fragments come immediately only when the tool sets `eager_input_streaming: true`. Without that flag, the Claude API buffers each parameter and sends it in one burst at the end.